Reason codes in Access Transparency, the Claude Platform record of people at Anthropic viewing an organization's data, describe the types of reasons for which Anthropic would access content. The people who review the findings of automated safety monitoring are a small, specialized team of approved reviewers, and nobody else at Anthropic does this review. They do it only while the workspace has Anthropic Human Review turned on.